**Matching compliance records that belong to the same meeting**

The record that Anthropic's Compliance API writes when the Claude Meetings assistant starts leaves out the meeting link. Start and stop records can still be matched, because they carry a keyed hash of the meeting's code or ID that stays identical across all of the organization's records holding it for that code or ID. This hash is the `meeting_digest` field, found on `meeting_assistant_started` and `meeting_assistant_stopped` activities in the `GET /v1/compliance/activities` feed.